An app whose other buttons say "Log in" can label its Claude option "Log in with Claude", and one that prefers "Sign in" can write "Sign in with Claude". "Sign up with Claude" and "Continue with Claude" are allowed as well, and so are "Link your Claude account" and "Link your Claude identity". These six wordings are the full list of phrases for the Claude sign-in button in Claude Platform OAuth, a beta service whose behavior can change, and the developer is free to pick any one.